An observatory's software group lets a Claude Fable 5.1 agent maintain its telescope-scheduling code and read plots of instrument readings. Their log of annoyances maps onto known agent behaviors of Claude Fable 5.1, each with a remedy:

- One tool call per turn: have it batch independent calls.
- Stopping early, or asking permission for work already requested: have it finish the whole task.
- Unrequested fixes, extensions or extra committed test files: keep changes and tests to what the task asks for.
- Whole files rewritten for small changes: prefer targeted edits.
- A lead agent idle while subagents run: let it keep working.
- Missed detail in charts and dense images: give it tools to crop and zoom.

For batching, this nudge goes at the end of the current request:

```text
First privately list what you need next; then request every item that doesn't depend on another's result in this one response.
```